The vendor-ai-review skill, part of the ai-governance-legal plugin in Anthropic's claude-for-legal GitHub repository, gives Claude a fixed list of 13 core AI-specific terms to check in every vendor AI agreement. In order, they are training on our data, confidentiality of inputs, model changes, output ownership/IP, liability for outputs, incident notification, human review rights, use restrictions, audit/auditability, subprocessors/model providers, data residency, term and termination, and stacked-vendor accountability. "Our" refers to the customer, since the review is always done from the side of the deployer or buyer.